An app for houseplant owners lets people attach a photo of a sick leaf. The developer notices that the replies never address the picture, while her logs show no errors at all.

With the Agent SDK, this happens when an image block, the part of a message that carries an image, has no `source` object. No error reaches the application code. Claude receives this text note in place of the image:

```text
[Image could not be processed: image block has no source object]
```

Claude then answers without the image, which explains replies that ignore the photo. Because nothing is thrown, her error handling has nothing to catch. The fix belongs in the code that builds the message: she checks that each image block she sends has a `source` object.